**`match` and `action` across Claude Tag API SDKs**

`match` and `action` are fields of a Bundle domain entry, the kind of entry that allows or blocks hosts in the Claude Tag API. That API is in beta and restricted to Claude Enterprise organizations. Some SDKs spell the fields differently:

| Field | C# | Go | Rust |
|---|---|---|---|
| `match` | `Match` | `Match` | `request_match` |
| `action` | `Action` | `Action` | `action` |

An error message that mentions `match`, such as the one for `domain_already_exists`, therefore refers to `request_match` in Rust code.